The Roles step of Managed authorization setup for a Claude connector is where an admin selects who should get the connector automatically. It treats two kinds of roles differently. The organization's built-in roles (User, Admin, Owner, Primary owner) appear as a single group and are selected together. Custom roles are selected individually. This step is part of Enterprise-managed auth on Team and Enterprise plans.